**Annotated code: storing effort availability as exceptions**

Claude's effort parameter, sent as `output_config.effort` in the Messages API, sets how many tokens a response uses. Many models are listed for effort on most cloud platforms, so a Python lookup stays short if it records only the gaps. This one covers eight models and the Messages API only.

```python
BEDROCK = "Amazon Bedrock"
AZURE = "Microsoft Foundry (hosted on Azure)"

# Cloud platforms whose Messages API list omits the model for effort
EFFORT_GAPS = {
    "claude-opus-5-6": {BEDROCK, AZURE},
    "claude-opus-4-7": {AZURE},
    "claude-opus-4-6": {BEDROCK, AZURE},
    "claude-opus-4-5-20251101": {BEDROCK, AZURE},
    "claude-sonnet-4-6": {BEDROCK, AZURE},
    "claude-fable-5-2": {BEDROCK, AZURE},
    "claude-fable-5-1": {AZURE},
    "claude-fable-5": {AZURE},
}
```

**Claude Opus 5.6.** The two gaps leave five entries that do list it: Amazon Bedrock (bedrock-runtime), Claude Platform on AWS, the two Claude Models on Google Cloud offerings and Microsoft Foundry (hosted on Anthropic).

**Claude Opus 4.7.** Its set holds Azure hosting alone. On Amazon Bedrock it is listed for the Messages API and for Managed Agents.

**Claude Opus 4.6, Claude Opus 4.5, Claude Sonnet 4.6.** Their sets are identical. Outside those two gaps, every Messages API and Managed Agents list includes them.

**Claude Fable.** Claude Fable 5.1 and Claude Fable 5 lack only Azure hosting, on any API. Claude Fable 5.2 adds the Amazon Bedrock Messages API as a second gap.

The `BEDROCK` constant must match "Amazon Bedrock" exactly. Amazon Bedrock (bedrock-runtime) is a different entry, and its Messages API list contains all eight models above.